A backend developer at an insurance broker built an in-house Model Context Protocol (MCP) server for quoting tools. Employees already sign in with Okta, and he would like Okta to hand out the server's access tokens as well, so that no second vendor is involved.

In the MCP Enterprise-Managed Authorization extension, the identity provider issues an ID-JAG (Identity Assertion JWT Authorization Grant), and the MCP client exchanges it at the server's authorization server for an access token. Okta can sit on the receiving end: Okta custom authorization servers accept Okta-issued ID-JAGs through the JWT bearer grant, with Okta for AI Agents.

He therefore needs Okta for AI Agents and a custom authorization server for his MCP server. The client sends the ID-JAG to that authorization server's token endpoint with the grant type `urn:ietf:params:oauth:grant-type:jwt-bearer`, and it does not redirect the user to the authorization endpoint.